**Guest policy rollout: workspace or channel, and what gets interrupted**

*Q: A freelancer joins some of our channels as a Slack guest next week. We'd like Claude quiet while guests are present. How, and what's the blast radius?*

Set the Claude Tag guest policy, which decides what Claude does while a Slack guest is present, to `restrict`. In Python, for a whole workspace:

```python
client = anthropic.Anthropic()

workspace = client.beta.organization.claude_tag.slack_workspaces.update(
    "slws_011CZkZnWa7xPc3uJfZe5LgT",
    settings={"guest_policy": {"type": "restrict"}},
)
```

Claude then doesn't answer while a guest is in a channel that inherits the policy. The change can end Claude's running sessions: in every inheriting channel for a workspace update, or in that one channel for a channel update. The Claude Tag API is beta and requires a Claude Enterprise organization.